**Usage and cost reports by project and project tag**

Reporting by project and project tag lets a Claude Enterprise organization retrieve usage and cost from its own systems, in addition to reading totals in claude.ai. A project tag is a label on a claude.ai project, made of a tag key such as `cost_code` and a value such as `CC-4410`, and the Admin API for setting it is in beta. Such reports can also be made to include tags on chats and sessions. The spend by project or tag page in claude.ai already counts those tags in its totals.